**One throttle for two kinds of traffic**

A property-management app lets tenants report repairs to an automated helper. Its developer put a single home-made throttle in front of all outgoing calls, and now cheap status checks queue behind the calls that start new jobs.

The helper runs on Claude Managed Agents, which is in beta (beta header `managed-agents-2026-04-01`). Its endpoints are rate-limited for each organization, with one limit per kind of operation:

| Kind of endpoint | Examples | Limit |
| --- | --- | --- |
| Create | agents, sessions, environments | 300 requests per minute |
| Read | retrieve, list, stream | 1,200 requests per minute |

Two throttles match this better than one: 300 per minute for creates and 1,200 per minute for reads. Because the limits are counted per organization, every service in the organization has to fit under them together. Organization-level spend limits and usage-tier rate limits apply as well.